**The legal profession at an inflection point**

The foreword of Anthropic's guide "Claude for the legal industry" opens with a claim about timing: the legal profession is at an inflection point. Three pressures are making the work more demanding. Matters are more complex, clients expect faster turnaround, and hiring is harder than it used to be. The guide argues that AI has meanwhile matured from a curiosity into a practical tool that can help with all three, and that firms and legal departments that adopt it thoughtfully now will be better positioned for what comes next.

Survey data backs the sense of rapid change. In the 2026 FTI Consulting / Relativity General Counsel Report, 87% of general counsel reported that their teams use generative AI, compared with 44% the prior year.

Anthropic places this growth in a longer pattern. Across drafting, research, diligence and matter management, the guide says, the legal industry has historically been fast to adopt any technology that drives productivity by accelerating repetitive workflows. The technology filling that role today, in Anthropic's account, is agentic AI, defined as "systems that act on the work, not just answer questions about it."

Anthropic says it is seeing this in action among legal teams that use Claude. It names seven uses: contract review and redlining, legal research, M&A (mergers and acquisitions) diligence, privacy impact assessments, matter management, regulatory monitoring, and outside counsel oversight.